A property insurer's claims tool asks a Claude Managed Agents (beta) agent to review hundreds of repair invoices. The backend restarts during a deployment, loses its in-memory record of background jobs, and the developer goes looking for a "list jobs" call to rebuild it.

Those jobs are dynamic workflow runs: units of many-piece work that the agent starts inside a session and that the server carries out on session threads. No Managed Agents endpoint lists them. The session's event history is the record to rebuild from.

After reconnecting, the backend lists the session's events with the `types[]` filter set to two values, `workflow_run.created` and `workflow_run.status_ended`. The first marks the start of a run and the second marks its end. Matching the two by `workflow_run_id` gives the answer: any run that has a created event and no ended event is still open.